Synthesize Bio is a plugin listed in the Claude marketplace under the tagline "Generate gene expression from a virtual human." It gives Claude two abilities: producing gene expression data and analyzing that data. The input is a natural language prompt, and the output comes from what Synthesize Bio calls a "virtual human." More about virtual humans, along with account registration, is available at https://www.synthesize.bio/.